**I thought the egress list only filtered hosts. Why can't my users turn off the shell sandbox in Code?**

The list does more than filter. In Code within Claude Desktop on 3P (third-party deployments), any `allowedEgressHosts` list other than `*` locks any shell sandbox on. Removing the key usually won't change that, because unset locks it on too. The exception for unset is narrow: only a local file sets up the app, and `blockReadsOutsideWorkingDirectories` is off.

Claude Code's own managed settings can change the outcome. They usually win over this behavior unless they set `parentSettingsBehavior: merge`, so check them whenever a session's sandbox doesn't match what the egress list implies.